After reading the morning regulatory digest, a deputy general counsel runs a second check in the afternoon when a colleague mentions fresh agency news. She fears the new run has wiped out the file she saved earlier.

It hasn't. The reg-feed-watcher skill in the regulatory-legal plugin of Anthropic's claude-for-legal repository looks for an existing file at the path for that day. If one is there, it appends a new section with a timestamped subheader instead of overwriting. The reason is that a single day may see multiple runs, such as a morning digest and an ad-hoc check.

What lands on disk matches the chat output exactly in content and format. The Markdown file includes the work-product header, the source tags showing where each item came from, and the footer telling readers to verify citations.